Organization requirements for signing in with Claude (beta) differ between developer and user. The developer must have a Claude Console organization on the first-party Claude API (`api.anthropic.com`). The user needs no Claude organization, provided the sign-in asks only for the account identifier, email address and name. The exception is an app that is limited to the developer's organization.